One standardized dev environment for a whole team, including members who are not technical, is the idea behind "Development for All", a capability in Niteshift's Claude Marketplace listing. The claim from Niteshift is that a single setup produces this standard environment, and that everyone on the team gains immediately from any change or optimization.